**Q: Our firm is particular about wording, and we have branded templates for everything. Can the Claude for Legal plugins follow our conventions, or are we stuck with how they write out of the box?**

They can follow your conventions, and there are two routes. The first is to drop your terminology, house style and branded templates into the plugin's `CLAUDE.md` file and its `references/` directory. The claude-for-legal README says the skills will pick them up from there.

The second route is to fork a skill. Every skill is a markdown file under `skills/`, so you can edit its steps, its gates and its output format to match how your team works.